**`subscription_type` is `null` in lots of my Claude Code Analytics API rows. Is data missing?**

Nothing is missing. `subscription_type` reports the subscription type attached to the usage, `enterprise` or `team`, and it is `null` when there isn't one. A companion field, `customer_type`, gives the kind of customer account and is either `api` or `subscription`. A record with `"customer_type": "api"` and `"subscription_type": null` is a normal result.

Be careful about what these values imply for coverage. Whatever they say, each record describes usage authenticated against your Claude Console organization and nothing else. If someone signs in to Claude Code with a Claude plan such as Pro, Max, Team or Enterprise, that usage belongs to their claude.ai organization and this API won't return it.